**Q: For long-horizon coding on Claude, where does paying for more effort stop being worthwhile?**

Effort sets how much the model thinks, calls tools, and self-verifies. Claude Opus 5.5 on Anthropic's SWE-bench Pro subset shows the shape: 87.4% of tasks solved at `low` for $0.11 USD per task, 92.8% at `medium` (its default) for $0.21, and 95.3% at `high` for $0.29. That stretch is steep. Above it, `xhigh` reached 96.7% for $0.74, in a single run.

Cutting effort has a real price on this kind of work. Claude Sonnet 5.5 at `medium` scored about 7 points below its default, `high`, on the same subset, for about 59% of the cost per task. These costs are per task, not per solved task, so sweep your own traffic to place the cutoff.